**Q: I'm new to running self-hosted Claude Managed Agents. Our company's model gateway doesn't allow streamed calls. I figured only big responses would be affected, but even a one-line reply fails. Is that expected?**

Yes. When the model gateway (the service your server's model calls pass through) refuses streamed calls, every turn fails while streaming is on, whatever the reply's length.

You have two ways out. The first is to make the gateway accept streamed calls. If you can't, turn streaming off in self-hosted Claude Managed Agents. That means raising the read timeouts of the gateway and its proxies to match `limits.model_call_timeout` (20 minutes by default), moving to the `gateway` provider if you use another one, and setting `inference.gateway.streaming` to `false` before you apply the change.